**Blocking or allowing the apps Claude can work in**

To block or allow apps for Claude in a Team or Enterprise organization, an Owner or Primary Owner edits the App access lists, though Anthropic acknowledges that these lists have gaps. The same two roles decide whether the underlying feature runs at all, since it starts disabled and they can enable or disable it. That feature, currently a beta, is computer use.